# The Zoho CRM Connector for Claude: An Introduction

Zoho CRM is a cloud-based sales and customer platform that puts sales, marketing, and customer service in one system. Teams keep their leads, contacts, accounts, and deals in it, and several named features support that work. Blueprint is used to follow structured sales processes, workflows and Cadences automate follow-ups, and Zia provides AI insights.

The Zoho CRM connector links Claude to this platform. Its listing in the Claude marketplace says the connector gives Claude secure access to the user's CRM, so that the user can read it, update it, and configure it through plain-language conversation in place of navigating screens and menus.

## What the listing says users gain

Three benefits are claimed in the listing. The first is less time spent on manual searching, data entry, and repetitive edits. The second is data that stays accurate and consistent at scale. The third is faster setup and administration of the CRM, without switching between tools.

## The listed tools

Four tools appear in the connector's listing, and each name begins with the prefix `ZohoMCP_`:

- `ZohoMCP_executeTool`
- `ZohoMCP_getFeatures`
- `ZohoMCP_getSchema`
- `ZohoMCP_listTools`